While filling in her land trust's AI use policy, Beatriz reaches the line "The feedback buttons are [on/off]" and has no idea which applies. In a Claude organization on a Team or Enterprise plan, user feedback is controlled by the Rate chats setting, under Organization settings > Data and privacy. It is either on or off, and an Owner can change it.

Anthropic's nonprofit guidance gives three steps: check how the setting stands now, pick one value, and note the choice in the policy. The note belongs in the part that explains how Claude handles the organization's data. If Beatriz leaves feedback on, the suggested wording adds a caution for staff: don't submit feedback on conversations that contain client or donor details.